**A conversation about stopping a tool in the Claude SDK tool runner: Python, Java and Ruby**

*Junior:* My Python agent uses the beta tool runner. When a user refuses `delete_branch`, I answer the call myself:

```python
runner.append_messages(message, tool_results)
```

The branch still disappears. Why?

*Senior:* In Python, that method doesn't hold the function back. It executes anyway.

*Junior:* Can I just `break` out of the loop?

*Senior:* That does prevent execution, but the call is left pending. Close the runner first:

```python
runner.close()
break
```

If the conversation should continue, put the check inside the tool function and return a "user declined" result.

*Junior:* Our Java team says answering from the loop works for them.

*Senior:* It does. That move is called a take-over: you inspect the yielded message, then send the assistant message and a `tool_result` for every call yourself. Java does it with `runner.setNextParams(...)`, and the function never runs. Ruby can stop it as well, from inside `each_message`:

```ruby
runner.feed_messages({ role: "assistant", content: message.content }, { role: "user", content: tool_results })
```

Ruby has a catch. Turns handled that way don't count toward `max_iterations`, so you need your own counter to bound them.

*Junior:* Maybe I'll drop the runner. I don't want Pydantic models for my tools either.

*Senior:* Approval is a fair reason, because the manual loop is the recommended approach for it. Pydantic isn't one. `@beta_tool` accepts raw JSON Schema, as `betaTool()` does in TypeScript without Zod. The other SDKs, Java and Ruby among them, use plain structs, maps or classes.